Checking an Excel model by tracing its formulas, detecting hardcoded values and running balance checks is what `/debug-model` does in Claude for Financial Services, and the skill behind that command is audit-xls. Messy tabular data in a spreadsheet is a separate job: normalizing and cleaning it belongs to clean-data-xls, which is listed with no slash command. Both Excel skills ship in financial-analysis, the core vertical plugin of Anthropic's anthropics/financial-services repository.